A reading-comprehension app for children stores short passages as ordinary strings. When a pupil asks about a passage, the app should highlight the sentence that supports the answer. So far the developer has glued passage and question into one prompt string, which leaves nothing to highlight.

The Anthropic C# SDK lets the passage travel as a plain text document with citations enabled, so that Claude's answer can point back into it. The text goes into the `PlainTextSource` constructor as an argument, and `Title` names the document. The document block and the question's `TextBlockParam` sit in the same `List<ContentBlockParam>`:

```csharp
new UserMessageParam
{
    Content = new List<ContentBlockParam>
    {
        new DocumentBlockParam
        {
            Source = new PlainTextSource("The grass is green. The sky is blue."),
            Title = "My Document",
            Citations = new CitationsConfigParam { Enabled = true },
        },
        new TextBlockParam { Text = "What color is the grass?" },
    },
}
```

Citations to plain text return as `CitationCharLocation`, with start and end character indexes.